An accountant labels each claude.ai Project with a cost code and maintains a lookup sheet to roll spending up by code.

The Claude API's beta Get Cost By Dimension endpoint can group by the label itself. Its `group_by[]` parameter takes Project tags as `tags.claude_project[<key>]`, and also `tags.claude_apps[<key>]` tags.

```
GET /v1/organizations/analytics/cost?starting_at=2026-05-01T00:00:00Z&ending_at=2026-05-08T00:00:00Z&group_by[]=tags.claude_project[cost_code]
```

The two kinds share a limit of 5 tags, which don't count toward the 5 dimensions. With `time_bucket_width` "1h" or "1m", only 1 tag is allowed. Grouping by a tag can't be combined with `group_by[]=rbac_group_id` or the `rbac_group_ids[]` filter, and it can lower the 31-day range limit. The request gets a 400 for a parent organization's API key, or where the organization can't use these tags.